**Is a hit on Claude's 1-hour prompt cache slower than a hit on the 5-minute one? I figured longer-lived entries sit somewhere colder.**

There is no such penalty. In Claude prompt caching, the 5-minute cache and the 1-hour cache (`"ttl": "1h"` in `cache_control`) behave the same with respect to latency. With either duration, you generally see improved time-to-first-token, meaning the wait before output begins, for long documents.

Choose between them by how often the prompt is reused and by cost. Prompts sent more often than every 5 minutes belong on the 5-minute cache, which refreshes at no additional charge. The 1-hour cache costs more and suits prompts reused less often than that but more often than hourly.